**Beta counterpart of SystemMessageParam?**

*Anthropic C# SDK, beta request. Which type carries a system instruction partway through the conversation?*

Use `BetaSystemMessageParam`. A mid-conversation system message is a system instruction added to the `Messages` list of a Claude API request, and the C# SDK has one type for it on each path. The regular path, `client.Messages.Create`, takes `SystemMessageParam`, while the beta path takes `BetaSystemMessageParam` instead. If you move a conversation loop from the regular path to the beta path, swap the type where you append the instruction.

As a reminder of what the message is for: it is added right after a user message, as the last entry or followed by an assistant turn, and the top-level `System` parameter is left as it was.